Forced replacements, meaning those triggered by `-replace`, `replace_triggered_by`, or a tainted resource, are not reported to the Anthropic Terraform provider by Terraform. If the resource has `deletion_protection` on, the plan can therefore finish without errors while the apply still fails. The failure can come late, after the apply has destroyed resources that depend on the protected one. Turn `deletion_protection` off before forcing the replacement.